**What headings does the Claude Cookbook's vulnerability detection agent use for its threat model?**

It uses five, always in the same order. That recipe (published April 22, 2026) is built with the Python Claude Agent SDK on `claude-opus-4-7`, and it hands the agent a fixed Markdown schema. A threat model there describes what could go wrong with a system, who would cause it and which outcomes matter, independently of any single bug. The title and headings are:

```markdown
# Threat Model: <system name>
## 1. System context
## 2. Assets
## 3. Entry points & trust boundaries
## 4. Threats
## 5. Open questions
```

Parts 2, 3 and 4 are tables, and part 5 is a bullet list. The first draft follows this schema, and so does the refined version saved as `THREAT_MODEL.md`.